**Q: A coworker sent me a file ending in `.mcpb` and said it's "for Claude." What kind of file is that?**

It's an MCP Bundle, usually shortened to MCPB. The file is a zip archive that holds a local MCP (Model Context Protocol) server and a `manifest.json`, the required metadata describing what the bundle does, how to run it, which tools it provides, and what configuration it needs.

The app that uses it is Claude Desktop, which installs the bundle as a desktop extension in a single click, much as a browser installs an extension. Double-clicking the `.mcpb` file starts the install. After that, the server from the archive runs on your own machine.